**How to read reviewer feedback in the skill-creator skill**

The skill-creator skill, in Anthropic's claude-plugins-official GitHub repository, guides Claude through building and improving skills. After the test prompts have run, the user reviews the outputs in a browser viewer and clicks "Submit All Reviews". These steps follow that review.

**1. Open `feedback.json` when the user says they are done.** The file has a `reviews` array and a top-level `status`:

```json
{
  "reviews": [
    {"run_id": "eval-0-with_skill", "feedback": "the chart is missing axis labels", "timestamp": "..."},
    {"run_id": "eval-1-with_skill", "feedback": "", "timestamp": "..."},
    {"run_id": "eval-2-with_skill", "feedback": "perfect, love this", "timestamp": "..."}
  ],
  "status": "complete"
}
```

**2. Sort the entries.** An empty `feedback` string, as in `eval-1-with_skill`, means the user thought that output was fine. Improvement work goes to the test cases that drew specific complaints, which here is `eval-0-with_skill`.

**3. Work out what lies behind each comment.** Feedback may be terse or frustrated. Claude is still to understand the task, what the user actually wrote and why they wrote it, and then pass that understanding into the skill's instructions. The skill asks Claude to explain the why behind everything it asks the model to do. Its argument is that today's LLMs are smart, have good theory of mind, and can go beyond rote instructions when given a good harness.

**4. Shut down the viewer server once it is no longer needed.** The launch step saved the server's process ID with `VIEWER_PID=$!`, so the command is:

```bash
kill $VIEWER_PID 2>/dev/null
```